**Platform engineer here. I'd like our capacity-planning tool to know our configured Claude API limits without a person typing them in. What should it call?**

Use the Rate Limits API. Anthropic released it on April 24, 2026, so that administrators could programmatically query the rate limits configured for their organization and its workspaces. Both levels are covered, so your tool can look up the organization's limits as well as those of its workspaces. The release described it as a capability for administrators, so involve an admin of your Claude organization when you set up the integration.